**Decision guide: over time or by dimension in the Claude Analytics API**

This guide covers three date-range endpoints in the beta organization Analytics API on the Claude platform. Two questions narrow the choice: whether the figure needed is tokens or dollars, and whether it should be shown over time or broken out by dimension.

**If the goal is token usage over time,** the matching operation is Get Token Usage Over Time, called as `GET /v1/organizations/analytics/usage_report`. It reports token usage over time across a date range. This endpoint is marked Legacy.

**If the goal is cost over time,** the matching operation is Get Cost Over Time, called as `GET /v1/organizations/analytics/cost_report`. Its figures are in USD and run over time across a date range. It is also marked Legacy.

**If the goal is cost split by dimension,** the matching operation is Get Cost By Dimension, called as `GET /v1/organizations/analytics/cost`. It returns cost in USD across a date range, broken out by dimension, and it carries no Legacy label.

```
GET /v1/organizations/analytics/usage_report   # tokens over time (Legacy)
GET /v1/organizations/analytics/cost_report    # USD over time (Legacy)
GET /v1/organizations/analytics/cost           # USD by dimension
```

Both over-time reports are therefore Legacy endpoints. They share that label with the two per-user reports, `user_usage_report` and `user_cost_report`, which makes four Legacy report endpoints in all under `/v1/organizations/analytics/`.